**My storage setup script started returning 401. Why?**

*It was registering and checking a bucket for Enterprise Frontier Safeguards fine earlier. Nothing in the code changed.*

Get a new access token. The Admin API requests that set up customer-owned storage for Enterprise Frontier Safeguards (a beta feature that keeps a workspace's Sealed Safety Data in a bucket in your own cloud account) use a short-lived token, and the remedy for a 401 error is to fetch a fresh one. The replacement has to meet two conditions: it carries the `org:admin` scope, and the account it belongs to has the admin role. Both requirements apply to every request in the setup, whether it registers, checks or attaches the bucket.